To see only the artifacts you want to keep at hand in Claude Desktop's Code tab, mark them from the artifact viewer or from the gallery, then filter the gallery down to the marked ones. The marking is called pinning, and both it and the pinned-artifacts filter were added on 2026-07-14 in version 1.21459.0.